**What is that commented-out `model_id_overrides` block in the provider samples for? Do I need it?**

You need it only when your cloud account has a model under an ID other than the one the self-hosted Claude Managed Agents server sends. Uncomment the lines in your provider's sample and map the Claude API ID to your account's ID. On Microsoft Foundry, for example, the server sends the model ID as the deployment name, so a deployment with another name gets mapped:

```yaml
inference:
  provider: foundry
  foundry:
    resource: my-resource
  model_id_overrides:
    claude-opus-5-6: team-a-opus
```

Both sides must refer to the same model. The server builds each request for the model that the agent names, so the setting can't swap in a different model.